Before a university workshop on adding video calls to Unreal Engine projects, the instructor wants to predict where students will get stuck so that he can prepare for it.

The partner-built Zoom plugin for Claude, in Anthropic's `knowledge-work-plugins` repository, gives him a starting list. Its Meeting SDK skill has a reference file, `references/unreal.md`, about the wrapper, the Unreal form of Zoom's Meeting SDK. The file names three common question patterns:

- "Which methods are available in C++ wrapper vs Blueprint wrapper?"
- "Why does wrapper behavior differ from native platform SDK docs?"
- "How do I validate wrapper version compatibility with Unreal Engine version?"

The first concerns which methods each of the two wrappers offers, the second concerns mismatches with the native documentation, and the third concerns matching versions. The instructor can plan a segment around each and send students to `../unreal/SKILL.md`, which the same file gives as the starting point.